After an incident review, a detection engineer at a game studio is told to make sure Sumo Logic catches the same suspicious pattern next time. He wants to check what his team already watches for, then add something new if there is a gap.

The Sumo Logic plugin for Claude can both query and create Cloud SIEM detection rules. It names two kinds, match rules and threshold rules, and provides four tools:

```
rules___getRule
rules___getRules
rules___createTemplatedMatchRule
rules___createThresholdRule
```

`rules___getRule` and `rules___getRules` retrieve existing rules, which answers his first question. For the gap, `rules___createTemplatedMatchRule` creates a match rule and `rules___createThresholdRule` creates a threshold rule. Rule work is part of the plugin's Cloud SIEM capability, alongside listing and investigating security insights.